Who does what? A grant-writing assistant's developer is drawing up a task board with a university client, and both sides assume that the other will create the storage. The developer has even offered to make the bucket in the vendor's own cloud account to save time.

On Claude Platform, the customer-held bucket setup for Enterprise Frontier Safeguards (EFS) divides the work clearly. The university, as the customer, creates the bucket in Amazon S3 or Google Cloud Storage, and it also creates any encryption key. The vendor, as the organization on Claude Platform, registers that bucket and then links a workspace with EFS to the customer.

The board therefore gets two columns. Under the university go the bucket and the optional key. Under the vendor go registration first and the workspace link second. At registration the vendor must set the university's user profile, which can't be added afterward.